Before deciding whether a cartographer deserves more Claude budget, the admin at a mapping company opens a second browser tab to look up how much he has used. The developer of their review screen wants both numbers next to the decision buttons.

For a Claude Enterprise organization, the Spend Limits API already attaches that context. A spend limit increase request with status `pending` normally carries a live `spend_summary`, showing the member's current effective spend limit (the limit that applies to them, whether set for them or inherited) and their period-to-date spend. The screen can fetch it with `GET /v1/organizations/spend_limit_increase_requests/{id}` and an Enterprise Admin API key holding `read:spend_limits`. The field might be `null` on a pending request if it could not be computed, so the screen needs a fallback such as "figures unavailable". On `approved` and `denied` requests, `spend_summary` is `null`.